A developer on a freight booking platform uses Sorbet throughout the Ruby codebase. While wiring in Claude, he prints one of the client library's fixed option values, expecting Sorbet's enum object, and gets a plain symbol. He wonders whether something is misconfigured.

Nothing is wrong. The Anthropic Ruby SDK doesn't depend on `sorbet-runtime`, so it cannot offer `T::Enum` instances. It supplies "tagged symbols" in their place: values that are always primitives at runtime, while the type checker sees a more specific type.

```ruby
# :auto
puts(Anthropic::MessageCreateParams::ServiceTier::AUTO)

# Revealed type: `T.all(Anthropic::MessageCreateParams::ServiceTier, Symbol)`
T.reveal_type(Anthropic::MessageCreateParams::ServiceTier::AUTO)
```

When the program runs, `Anthropic::MessageCreateParams::ServiceTier::AUTO` is simply `:auto`. Sorbet reveals it as both a `ServiceTier` and a `Symbol`, so his code should treat the constant as a symbol.